**Q: My guess is that `differentiation.json` in Anthropic's `k12-lesson-differentiation` skill works like a layout spec, so a `workspace` block tells Claude what box to draw. Is that right?**

No. In this skill, from the k12-teacher-skills repository, `differentiation.json` is the content rather than the layout. Its blocks say what a thing is, not how it looks. A `workspace` block just means room to write, and Claude is told to design each block in whatever way serves the page. The firm rules concern the content itself: everything in a document must go into its Claude Doc or onto its Design pages, and shared wording is used word for word.